**Q: I seem to remember that reloading a saved scVI model means handing it the data object again, not only the path. Is that so?**

You remember correctly, going by the example in the scRNA-seq integration reference of the scvi-tools skill in Anthropic's bio-research plugin. There a trained scVI model is saved for later use with `model.save`, and it is brought back with `scvi.model.SCVI.load`, which receives both the saved location and the AnnData object (the `adata` variable holding the single-cell data):

```python
model.save("scvi_model/")

model = scvi.model.SCVI.load("scvi_model/", adata=adata)
```

The same path, `"scvi_model/"`, appears in both calls, and the data is passed at load time through the `adata` argument.